The strict tools per request limit is one of the complexity limits for structured outputs on Claude 5.5 and earlier models, including Claude Mythos Preview. It caps a single request at 20 tools that have `strict: true`, the setting that turns on strict tool use. Tools that are non-strict don't count toward the cap.